An invoice that has already been completed for a Claude Team plan cannot be changed after the fact. Any edits reach only the billing cycles still to come. This forward-only rule governs updates to the plan's billing details, including a Tax or VAT ID that is added or modified after signup through Billing Settings.